After several acquisitions, a parking-garage operator has services in Go, Java, Rust and PHP, each managing its own attendant-support agent. All four teams are told to strip out the helper-agent setup, and each asks how to express "nothing" in its language.

Claude Managed Agents (beta) holds that setup in the agent's `multiagent` block. An update preserves omitted fields, so clearing the whole block means sending `"multiagent": null` explicitly. The SDK forms are:

- Go: `Multiagent: param.NullStruct[anthropic.BetaManagedAgentsMultiagentParamsUnion]()`
- Java: `.multiagent(Optional.empty())`
- Rust: `.multiagent(Nullable::Null)`
- PHP: `requestOptions: ['extraBodyParams' => ['multiagent' => null]]`

The PHP team should notice that its null travels through `extraBodyParams` in the request options. These forms remove the entire block, which differs from setting one entry inside it to `null`. That narrower move only resets the entry to its default.